**Questions and answers: Spotify on developer experience for agents**

*Who presented Spotify's approach, and where?*
Spotify's Chief Architect & VP of Engineering, Niklas Gustavsson, presented it in a Code with Claude session held in London. The session's title was "Coding is no longer the constraint: scaling DevEx to teams and agents at Spotify," where DevEx means developer experience. Its subject was the bets Spotify was making on developer experience for agents.

*Which Spotify systems was its coding agent connected to?*
Spotify plugged Honk, its background coding agent, into two systems. One was Fleetshift, the company's migration platform, and the other was Backstage, its software catalog.

*Does standardization matter for agents, or only for human teams?*
Spotify's answer is that it matters for both. While building Honk, Spotify learned that the standardization that makes its engineering teams effective is the same standardization that makes agents effective. The session title likewise names teams and agents together as the audience to which developer experience is scaled.

*How does Spotify regard guardrails?*
In the view Gustavsson's session put forward, making guardrails firmer speeds work up and does not hold it back. The session description stated the point as "firmer guardrails are accelerators, not constraints," and named the reasoning behind it as one of the things the audience would come away with.